**Q: How do I lock down who can reach a workspace's uploaded files on Claude Platform on AWS?**

Use AWS IAM. On Claude Platform on AWS, the cloud provider's IAM controls access to workspaces, and an IAM policy can name a specific workspace in order to grant or deny access to it. That is the control that matters for the Files API, because an uploaded file isn't scoped to a user, conversation, or session: it is accessible to everything with access to its workspace. So place the files in their own workspace, then write policies that name that workspace. If workspaces are meant to separate tenants, review how access works on this platform before relying on them.